Archive is not always requested directly: Claude Managed Agents (beta) archives a scheduled deployment on its own in two cases tied to the deployment's agent. If the agent is archived, that same operation archives the deployment. If the agent is deleted, the deployment is archived later, when the next scheduled trigger detects that the agent is missing. Neither case records a deployment run, the record normally written for each attempt to start a session. Archive is terminal, so the cron schedule ends and the deployment cannot be modified.